The LinkSquares plugin for Claude, a contract lifecycle management plugin on the Claude marketplace, has two tools named for agreements, `create_agreement` and `download_agreement`, and two named for contract templates, `list_contract_templates` and `start_contract_template`. It also includes a tool called `update_form_field`. These five appear in the plugin's list of 14 tools, and creating agreements is among the uses that its listing describes.